A salesperson with no programming background ended up building tools that Anthropic's Sales team uses. He had not opened a terminal or written a line of code before joining Anthropic in 2024, where he was a startup account executive. His name is Jared Sires, and Anthropic told his story in a profile dated June 5, 2026, titled "How one Anthropic seller rebuilt his team's workflows with Claude Code."